`onSendQueryPrivilegeChanged(bool canSendQuery)` and `onFailedToRequestSendQuery(bool bTimeout)` are the Zoom Meeting SDK for Windows callbacks about the privilege to send AI Query questions to AI Companion. The first reports a gain of that ability when `canSendQuery` is true and a loss when it is false. The second fires when getting the privilege failed. Both appear in the Zoom plugin's example in anthropics/knowledge-work-plugins:

```cpp
void onSendQueryPrivilegeChanged(bool canSendQuery) override {
    if (canSendQuery) {
        // Can now send questions
    } else {
        // Lost ability to send questions
    }
}

void onFailedToRequestSendQuery(bool bTimeout) override {
    // Failed to get send query privilege
}
```